**Q: Our reporting tool asks customers for either a Console Admin API key or a `read:analytics` key. Does that cover everyone who can query Claude usage and cost?**

It misses two cloud platforms. On Claude Platform on AWS and on Claude Models on Google Cloud (Anthropic managed), requests to the Usage and Cost Analytics API (beta) authenticate with the platform's own credentials instead.

| Customer | Credential |
| --- | --- |
| Claude Console organization | Console Admin API key or another Admin API credential, such as an `org:admin` access token |
| Claude Enterprise organization | Key with the `read:analytics` scope |
| Claude Platform on AWS | That platform's own credentials |
| Claude Models on Google Cloud (Anthropic managed) | That platform's own credentials |